Editing how a Claude Console organization is monitored through OpenTelemetry takes an access token with the `org:admin` scope when the alternative on hand is a Console Admin API key. The API key exception doesn't help here: with it enabled, that key remains unable to create, update, or delete a destination, or to alter which workspaces a destination covers. In the Admin API, the affected requests include `POST /v1/organizations/telemetry_destinations/{destination_id}` and `DELETE /v1/organizations/telemetry_destinations/{destination_id}`, along with the workspace requests under `/v1/organizations/telemetry_destinations`.